Compiling a list of small European software firms that build on Anthropic's models, a trade journalist needs the basic profile of one of them and the name of the person to quote. Anthropic's customer case study on ChatAndBuild supplies those details. It lists the industry as Software, the company size as Small, the location as Europe and the Anthropic product used as the Claude Platform. The person who speaks for the company throughout is Christel Buchanan, identified as Founder and CEO of ChatAndBuild. For the journalist's one-line description, ChatAndBuild is an AI-powered no-code app development platform on which people create AI applications using natural language, without needing coding experience.